**Why the directory portal asks for an `https://` URL**

When an author submits an MCP server to Claude's Connectors Directory, the developer portal requests a URL that begins with `https://`. The request reflects a rule for what can be listed: the server has to be internet-hosted and reachable over HTTPS. A server that is local can't be submitted by itself, and its route into the directory is to be part of a plugin. A remote server with an HTTPS address is submitted under the type called **MCP connector**.